**`resumption_request_changed`**

`resumption_request_changed` is an HTTP 400 error from the Claude API beta Messages endpoint that can occur when continuing a paused response. It has two possible causes. The request may differ from the paused request in a field that it must keep, or the appended blocks may not be the complete blocks returned before the pause. The error message names the first field that differs. The fix is to send the same value, or the complete blocks.

```
error_code: "resumption_request_changed"
details: BetaResumptionRequestChangedErrorDetails
```